The session endpoints of the Compliance API leave out three groups of Claude Code sessions:

- sessions authenticated with a Claude Console Developer API key
- sessions run through Amazon Bedrock, Google Cloud, or Microsoft Foundry
- Claude Code cloud sessions, which run on cloud infrastructure instead of the user's machine, including Claude Code cloud scheduled tasks (formerly called routines)

The third group has an exception: a cloud session is captured if it belongs to a project in the new projects experience, where coverage is in beta.